The feature-risk-assessment skill in Anthropic's `product-legal` plugin instructs Claude to aim for 2-5 distinct risks, "not 15". Each risk gets a heading of the form `### Risk [N]: [Short name]` and seven fields: Scenario, Who gets hurt, How likely, How bad if it happens, Existing mitigations, Gap, and Residual risk. The last field answers whether the risk that remains after existing mitigations is acceptable or needs more.